An architecture firm wants its drawing-review agent to keep uploaded plans in an S3 bucket. On the firm's self-hosted Claude Managed Agents server, the developer has set `files.store.backend` to `s3`, the file store choice for the Files API, and now has to say where the bucket is.

The `s3` backend, which needs `store.backend: postgres`, takes `files.store.s3.bucket` for the bucket's name and `files.store.s3.region` (`CMA_FILES__STORE__S3__REGION`) for its AWS Region. The region defaults to the value of `AWS_REGION`, and it is required unless that variable is set.

The other backends have location settings of their own:

- `azure` uses `files.store.azure.account` for the storage account and `files.store.azure.container` for the container in it.
- `gcs` uses `files.store.gcs.bucket` for the bucket's name.
- `directory` uses `files.store.directory.path`, which must point to a directory that already exists.

Each of these settings applies only to its own backend.